**`skipApprovalsEnabled` is `true`, mode still off. Why?**

Claude Desktop on 3P, version newer than 20.3155.0.

**Answer:** Something else is probably overriding the key. Any one of three conditions turns off the **Skip all approvals** mode (bypass permissions mode, where Claude acts in a task without asking) even where `skipApprovalsEnabled` is `true`:

1. The managed-configuration key `disableBypassPermissionsMode` is `true`.
2. Claude Code managed settings on the device set `permissions.disableBypassPermissionsMode` to `"disable"`.
3. You use the Enterprise Admin Console and your organization is HIPAA-ready.

Check the first two separately, because one is in the Claude Desktop configuration and the other is in Claude Code's managed settings on the device. Also confirm that you're testing in a task or scheduled task in the Claude tab, since chats and project chats can't use the mode.